When older and newer Claude Code versions handle the same background sessions, the older one should not erase fields that the newer one wrote. Agent view, the research-preview screen opened with `claude agents`, gained that guarantee in two steps. Version 2.1.195 kept newer sessions visible in the list and kept their fields intact in `state.json`. Version 2.1.200 let newer sessions keep accepting input across a restart of the supervisor, the manager of session processes, by extending the guarantee to the session list in `roster.json`.